Picking a model for an agent starts with checking that the feature supports it. If you want Haiku, the choices are `claude-haiku-4-5-20251001` and `claude-haiku-5-5`. For Sonnet there are `claude-sonnet-4-6`, `claude-sonnet-5`, `claude-sonnet-5-5` and `claude-sonnet-5-6`. Opus offers `claude-opus-4-5-20251101`, `claude-opus-4-6`, `claude-opus-4-7`, `claude-opus-4-8`, `claude-opus-5`, `claude-opus-5-5` and `claude-opus-5-6`. Mythos covers `claude-mythos-preview`, `claude-mythos-5`, `claude-mythos-5-1` and `claude-mythos-5-2`, while Fable covers `claude-fable-5`, `claude-fable-5-1` and `claude-fable-5-2`. Together these are the models supported by Claude Managed Agents, a beta feature.